# Worked example: the built-in GitHub connector in Claude Desktop on 3P

Priya uses Claude Desktop 20.24353.0 on a third-party (3P) deployment. Her administrator deployed `github`, an MCP server bundled in the app, with no `toolPolicy`, the per-tool approval policy.

**Signing in.** Priya signs in with GitHub CLI, so GitHub CLI keeps her token. Otherwise the token would be stored encrypted on her device. If she later selects **Disconnect** in connector settings, she leaves the connector but stays signed in to GitHub CLI.

**A task outside Auto mode.** A GitHub write tool triggers a prompt, and she picks **Allow for this task**, an option that can appear from version 19.28495.1. It covers that one tool until she archives or deletes the task or quits the app. On 20.24353.0 or later the approval can still apply after she reopens the app, for up to four hours from when she gave it, unless `mcpPersistentAlwaysAllowEnabled` is `false`.

**A Code session in Auto mode.** Auto mode lets a safety classifier decide on many write calls, yet Priya is still prompted here. With no covering policy entry, GitHub tools in a Code session keep asking, and so does a scheduled task's run in the Code tab. The other cases that ask in Auto mode are tools set to **Always ask** (20.12914.0 or later) and eleven Microsoft 365 tools.

**A policy change.** The administrator then sets `"allow"` on `"*"`. That covers write tools that ask by default, but not a small set of irreversible GitHub actions such as merging a pull request. Merging needs `"allow"` under the tool's exact name. A narrower wildcard would cover no write tool that asks by default.